**A reconnect started on Friday evening**

A pharmacy-chain shift scheduler unlinked a customer at six on Friday to replace its credentials. Nobody able to approve was at work, and requests billed to the chain were refused all weekend.

Linked billing, in the beta Claude Platform OAuth service, stops billing through a connection from the unlink until the new code exchange succeeds. For a connection with a refresh token, begin by fixing a time with someone who holds the Admin or Billing role in the customer's organization. At that time:

1. Unlink the customer if the profile reads **Linked**.
2. Send them to approve with their existing user profile and the same scope, `offline_access` included.
3. Overwrite the stored `connection_id` and OAuth tokens with the new values.

The profile then reads **Linked** once more.